At a small software company, three teams share one complaint. The support bot asks returning customers the same questions, the research helper forgets last week's reading, and the analytics agent rediscovers a dataset's quirks on every run. They saw note-keeping demonstrated for code review and assumed it applied only there.

The Claude memory tool (`memory_20250818`) on the Claude API suits all three. A customer support agent can store user preferences and common issue resolutions. A research assistant can accumulate domain knowledge across sessions. A data analysis agent can remember dataset characteristics and successful techniques.

Each team adds the tool in the Python SDK and executes Claude's file calls in its own application, because the tool is client-side:

```python
tools=[{"type": "memory_20250818", "name": "memory"}]
```

Passwords, API keys and PII do not belong in the files. The Claude Cookbook tutorial for Claude Sonnet 4.6 (May 22, 2025) described memory as in beta.